How many people chose an answer, what the average rating was, and which themes are common in this week's responses are all questions about what people answered on a form. Requests for trends or a summary fall in the same group. For Jotform forms, the Form Creator plugin in the Claude marketplace handles such questions with its analyze-submissions skill.